**The toolset is called `agent_toolset_20260401`. Is that same string the beta header for Claude Managed Agents, or is there a different one?**

They're two separate identifiers. `agent_toolset_20260401` is what you use when creating an agent to enable the full set of built-in tools, such as `bash`, `read` and `grep`. The required beta header value is `managed-agents-2026-04-01`, written with hyphens and a dashed date.

A beta header is how the Claude API gives you access to experimental features and new model capabilities before they become part of the standard API. The agent toolset is in beta on every model, so `managed-agents-2026-04-01` is required whichever model your agent runs on.